One turn spread over several requests calls for different stop-reason handling in the Claude Messages API. The usual advice, such as raising the limit after `max_tokens`, running the tool after `tool_use`, resending assistant content after `pause_turn`, falling back to another model after `refusal`, or treating output as truncated after `model_context_window_exceeded`, belongs to the standard steps. Those steps and their samples are set aside for these five `stop_reason` values when the request enables Resumable Messages, the beta feature that makes multi-request turns possible and supplies its own steps.